Whether an application reaches Claude through Microsoft Foundry, Claude Models on Google Cloud (Google managed or Anthropic managed), Claude Platform on AWS, or the Claude API itself, it can tell a supported model how many tokens an entire agentic loop may use. On every one of these platforms the capability is in beta. The feature is task budgets, and its beta header value is `task-budgets-2026-03-13`.